# How to diagnose a plugin MCP server that never connects in Claude Code

A Claude Code plugin can bundle an MCP (Model Context Protocol) server. When that server is configured but never comes up, work through these steps in order.

**1. Check the status.** Type `/mcp` inside your Claude Code session. A healthy server is listed as connected.

**2. Capture the startup error.** Start a session with debug logging from your shell:

```shell
claude --debug
```

Nothing extra appears in the terminal, because the `--debug` flag doesn't print there. The error that the server printed while starting goes to a log file:

```text
~/.claude/debug/<session-id>.txt
```

**3. Reconnect if the failure was recent.** This applies to a plugin's stdio server. If a connection to it failed less than 15 minutes before you ran `claude --debug`, Claude Code doesn't start the server in the new session. Open `/mcp`, go to the server's menu, select **Reconnect**, and only then open the log.

**4. Look for a dropped entry.** A server entry in the plugin's `.mcp.json` that fails the schema is dropped, and the debug log records this line:

```text
Invalid MCP server config for <server> in <path>
```

**5. Validate the plugin directory.** To find the bad entry without loading the plugin, run `claude plugin validate` in your shell on the plugin directory. The command reports the entry as an error. Before v2.1.281, `claude plugin validate` didn't check `.mcp.json`, so on those versions a clean result says nothing about that file.